**Reference card: which agent settings change the token price in Claude Managed Agents**

Tokens in a Claude Managed Agents session start from the standard per-model rates. Two fields in an agent's configuration move those rates.

**`model.speed`.** When it is set to `"fast"`, fast mode premium pricing applies to the agent.

**`model.inference_geo`.** When it is pinned to `"us"`, the data residency multiplier applies: every session that runs this agent pays 1.1x the standard rates for its tokens. US-only inference on the Messages API carries the same 1.1x multiplier. On Claude Opus 5.6, for example, the $20 per million output tokens becomes $22.

**Rules that follow from what the session does**

- Prompt caching multipliers apply exactly as they do outside sessions. Look up the cache read price per model, because it differs: $0.20 per million tokens on Claude Opus 5.6, $0.50 on Claude Opus 5, $0.10 on Claude Sonnet 5.6.
- Web searches triggered inside a session cost the standard $10 USD per 1,000 searches.

**A rule that never applies**

- The Batch API discount is unavailable to sessions.

**Where this card is valid**

Claude Managed Agents is not available on partner-operated cloud platforms, apart from Amazon Bedrock. On Bedrock the bill comes from AWS, and the Managed Agents rates that Anthropic lists do not apply, so none of the figures above should be used for a Bedrock estimate. On Claude Platform on AWS, session token and runtime charges convert to Claude Consumption Units at the standard rate.